**I vaguely remember Anthropic revising its consumer terms back in spring 2024. Can you give me the quick rundown of what actually changed?**

Anthropic named four key changes in the Consumer Terms of Service update that took effect April 15, 2024. The first was enhanced clarity: the terms were reorganized and simplified, with some help from Claude. The second was an updated definition of "Providers," which came to include Anthropic's affiliates, licensors, distributors, and service providers. Third, Anthropic clarified its terms on software updates, including that it may offer automatic updates. Fourth, it clarified that its software may include open source software and described how open source license terms interact with the Consumer Terms. Anthropic encouraged reading the full text as well.